**Moving a 0.x integration across the 1.0.0 line**

Priya maintains a customer-support backend pinned to version 0.137.0 of the Anthropic TypeScript SDK. A dependency bot has opened a pull request that bumps it to 1.0.0, and she is about to approve it like any routine update.

This bump deserves a closer review. Version 1.0.0 of the Anthropic TypeScript SDK, released on 2026-10-21, added support for the new API version 2026-10-21, and that addition was marked as a breaking change. Priya should run her test suite against the new release before merging.

The upgrade also helps her finance script, which pulls the organization's spending caps and sorts out one workspace's entries by hand. Release 1.0.0 added a `workspace_id` filter and the `usage_tier` scope type to the list spend limits method, so the script can ask for one workspace's limits with `workspace_id`.